**Message Threads: storage, encryption and deletion**

Message threads are a beta of the Claude Messages API (header `message-threads-2026-08-12`) that keep a conversation on the server so later requests send only new messages. Four rules govern the stored data. The thread lives in memory. It is encrypted under a server-managed key. It is never written to durable storage. The API deletes it no more than 1 hour after its last use. None of this makes the feature ZDR eligible: message threads are not ZDR eligible. The 1-hour deletion limit is separate from expiry, which happens 5 minutes after a thread's last request.